**How to Get Tomorrow's Meetings Ready with Claude in Chrome**

These steps use Claude in Chrome, the Chrome extension through which Claude reads and operates web pages, together with Google Calendar and Gmail.

**Step 1: Set up two tabs.** Open Google Calendar on tomorrow's date. Open Gmail in a second tab. Confirm that you are logged into both, since Claude moves between these tabs to collect context for each meeting.

**Step 2: Say what to check.** A prompt can spell out a checklist for every meeting:

```
Look at my calendar and help me get ready for tomorrow.

For each meeting:

- Tell me if it's internal or external (check the attendee domains)
- Find any recent email threads with those attendees about this topic
- Flag if the meeting is missing a room (for in-person) or a video link (for remote). If it is, assign one to the meeting.
- For external meetings, note anything I should review beforehand, like relevant docs attached to the meeting or related emails.

Give me a quick prep summary for the day, finding what needs my attention before I show up.
```

An attendee's domain is the part of the email address after the @ sign, such as @acme.com, and Claude uses it to separate internal meetings from external ones.

**Step 3: Review the gaps.** Read through the meetings that Claude reports as lacking a room or a link, along with its suggested fixes.

**Step 4: Approve the changes.** Claude can book rooms and add video links directly to the calendar events. Your approval can carry a preference:

```
Yes, book those rooms and add the Meet link. Use a room on the 6th floor if available—that's where I sit.
```